**Two Lawyers, One Tool: Comparing Accounts of SuperLawyer**

SuperLawyer, the AI legal assistant from South Korea's Law&Company, applies Claude to legal research and precedent analysis, to drafting and creating documents, to summarizing case law, to conversation based on documents, and to checking regulatory compliance. Anthropic's case study on the company quotes two users who describe the benefit in different terms.

| | Partner attorney | Solo practitioner |
|---|---|---|
| Background | 15 years of experience | Independent lawyer |
| Main theme | Time recovered | Modularized case handling |
| Point of comparison | Tasks that took 3 hours to 2 days | A team of 10 junior developers |

The partner attorney spoke about speed and priorities: "Tasks that used to take 3 hours to 2 days now take minutes, allowing me to devote more time to high-priority tasks."

The solo practitioner spoke about how cases are organized and used an analogy from software development: "SuperLawyer enables the modularization of case handling—it's like how a single developer using Claude can be as effective as a team of 10 junior developers." The case study describes the impact on independent lawyers as even more dramatic.

Survey results in the same case study set these individual accounts against the wider user base. Time savings were reported by 92.5% of users, and for 46.8% the savings exceeded 30 minutes per hour of work. Cost savings were reported by 70%, while 30% noted a "meaningful reduction in costs."